A finance team's internal tool sends Claude a series of spreadsheet requests, one after another, and Sofia, the engineer watching token usage, suspects that every call repeats the same setup. The tool uses Claude Skills (beta) through `client.beta.messages.create()` in the Anthropic Python SDK. Each request names its skill in the `container` parameter, for example `{"skills": [{"type": "anthropic", "skill_id": "xlsx", "version": "latest"}]}`. Among its token optimization tips, the Claude Cookbook notebook "Introduction to Claude Skills" (October 2025) recommends reusing containers: take the `container.id` from a previous response and use it again, which avoids reloading skills. Sofia changes the tool to keep the `container.id` from the first response and reuse that container for later requests. She can compare token counts before and after the change through `response.usage.input_tokens` and `response.usage.output_tokens`.